Neither the eligibility list nor the matching script is required by every platform that offers Enterprise Frontier Safeguards (EFS). If Anthropic told a platform that its customers apply directly, both drop out of the prerequisites. The standard eligibility check, the profile creation and marking step, and the approval step are then replaced as a group by the onboarding flow for a customer who applies to Anthropic.